**Once I switch to server-side compaction, are thinking-related request failures on Claude Sonnet 5.5 fully behind me?**

Not entirely. The switch is the right move: Claude Sonnet 5.5 has preserved thinking, so a client-side prune that edits earlier tool results invalidates the thinking blocks after them and can bring a 400 error. Server-side compaction doesn't count as rewriting a tool result, and neither does server-side context editing. One risk remains. Any turns you keep after the compaction's summary follow their own rules about when their thinking must be sent back and when it must be removed, so the request can still fail. Look up those rules for compaction with preserved thinking before shipping.